# Design note: maintaining a documentation folder with Claude Code

**Goal.** Keep a folder of markdown guides organized, and keep the code comments of the same project up to date.

**Why Claude Code suits a folder with no code in it.** The tool works in any directory. A notes vault, a documentation folder or any other collection of markdown files can be searched, edited and reorganized just as source code would be. Start it from the folder:

```bash
cd /path/to/project/docs
claude
```

**Editing in another application at the same time.** Writers can keep using their own editor. Claude reads files fresh on each tool call, so a change saved elsewhere is visible the next time Claude reads that file.

**Surveying before reorganizing.** An `@` reference to a directory gives Claude its file listing without the contents, which suits questions about layout:

```text
What's the structure of @guides?
```

**Routine for code comments.** From the project root, run four prompts in order: identify, generate, enhance, verify.

```text
find functions without proper JSDoc comments in the auth module
```

```text
add JSDoc comments to the undocumented functions in auth.js
```

```text
improve the generated documentation with more context and examples
```

```text
check if the documentation follows our project standards
```

State the style you want, whether JSDoc, docstrings or something else. Ask for examples, and request coverage of public APIs, interfaces and complex logic.